**Troubleshooting Claude artifacts**

An artifact is a design, deck, document, dashboard, or small tool that Claude opens beside your conversation. These entries cover problems with plans, settings, and editing.

**Claude isn't creating artifacts.** The plan alone doesn't block them: Free, Pro, Max, Ultra, Team, and Enterprise can all create artifacts in a chat, and Claude Code supports them on every plan that includes Claude Code. Check whether Cloud code execution and file creation is turned on, because artifacts require it. The updated Settings layout calls it Create and edit files. Look in Settings > Capabilities on Free, Pro, Max, or Ultra, and in Organization settings > Capabilities on Team or Enterprise.

**Sharing settings can't be changed on a phone.** Claude for iOS and Claude for Android let you request a design, deck, or doc and then view and edit it. To change sharing settings, open Claude on the web or Claude Desktop.

**An artifact can't connect to apps or store data.** Both features require Pro, Max, Ultra, Team, or Enterprise. The Free plan includes neither.

**Edit requests left on several files haven't been applied.** When Claude drafts across multiple Markdown files, as it does for a skill or plugin, the requests you leave are added to your next message and wait there. The file list shows the number pending in each file. Send the message, and Claude applies the whole batch in one pass.

**A new artifact can't be made in the legacy style.** Artifacts made in a chat before September 16, 2026 are legacy artifacts, and new ones can no longer be created. Existing ones keep working and can still be published and shared. To view the code, copy the content, or download one, use the controls at the top of the artifact panel.